An executive assistant who tinkers with code is saving a script that condenses her chief executive's weekly updates. Her first idea is a short, general file name about summarizing mail, and she wonders whether that follows the project's habits.

It does not. The action-creator skill in Anthropic's Email Agent Demo asks for kebab-case names (lowercase words joined by hyphens) that reflect the user-specific operation. Her case is one of its examples: `summarize-weekly-updates-from-ceo.ts`, not `summarize-emails.ts`. The others are `send-payment-reminder-to-acme.ts` instead of `send-email.ts`, `forward-bugs-to-engineering.ts` instead of `forward-email.ts`, and `archive-newsletters-from-techcrunch.ts` instead of `archive-emails.ts`. The names follow from a point that the skill marks as important: "Templates should be specific to the user's actual workflows, vendors, teams, and processes." Her file goes in `agent/custom_scripts/actions/` with the other action templates.